Before a gradual rollout, the team behind a piano practice coach asks what happens to lessons already in progress. Some students will move from Claude Haiku 4.5 to Claude Haiku 5.5 mid-conversation, and a rollback switch could move them back again.

The two directions differ in how they treat thinking blocks, the content blocks that hold the model's reasoning. Upgrading a conversation from Claude Haiku 4.5 to Claude Haiku 5.5 keeps its reasoning. Rolling back loses the newer part: Claude Haiku 4.5 can't read thinking blocks that Claude Haiku 5.5 wrote, so the API drops them from requests to Claude Haiku 4.5. It does this without an error, which means a rollback test that only watches for failed requests won't reveal the loss.

In both directions, the team keeps sending each lesson's complete history through the Messages API.